# How to write the upstream API client for an MCP server (SDK v2)

These steps follow the example server in the Node/TypeScript guide for MCP TypeScript SDK v2, part of the mcp-builder skill in Anthropic's anthropics/skills repository.

**1. Check for the credential at startup.** The example reads `EXAMPLE_API_KEY` from the environment and stops immediately if it is absent:

```typescript
const API_KEY = process.env.EXAMPLE_API_KEY;

if (!API_KEY) {
  console.error("EXAMPLE_API_KEY environment variable is required");
  process.exit(1);
}
```

**2. Send the key and combine two abort signals.** The key travels in an `Authorization: Bearer` header. Each tool handler passes in `ctx.mcpReq.signal`, and the client merges it with a timer, so the request ends when the MCP client cancels the call or when 30 seconds pass.

**3. Translate timeouts only.** A timeout arrives as a `DOMException` named `"TimeoutError"`. The example swaps it for a sentence that suggests a way forward and rethrows every other fetch error as it is.

```typescript
let response: Response;
try {
  response = await fetch(url, {
    headers: { Authorization: `Bearer ${API_KEY}`, Accept: "application/json" },
    signal: AbortSignal.any([signal, AbortSignal.timeout(30_000)])
  });
} catch (error) {
  if (error instanceof DOMException && error.name === "TimeoutError") {
    throw new Error("The Example API did not respond within 30 seconds. Try again, or narrow the query.");
  }
  throw error;
}
if (!response.ok) throw new ApiError(response.status);
```

**4. Keep the status code on HTTP failures.** A response whose `ok` property is false becomes an `ApiError`. The class stores the status as a read-only field, which lets calling code distinguish a 404 from any other failure:

```typescript
class ApiError extends Error {
  constructor(readonly status: number) {
    super(httpErrorMessage(status));
  }
}
```

The helper `httpErrorMessage` turns the numeric status into the error's message text.